**Q: I'm new to hosting Agent Battle. The server config mentions `WORKSHOP_KEY`, but the participants' file has `LEADERBOARD_KEY`. What's going on?**

They are the same secret under two names. On the Agent Battle event server (anthropics/cwc-workshops), the environment variable `WORKSHOP_KEY` holds the shared secret that participants' bots use for two things: POSTing scores and registering with the relay, the part of the server that connects cloud agents to bots. Participants receive that value as `LEADERBOARD_KEY` in the repo's `.env.event` file.

Setting `WORKSHOP_KEY` is recommended but not required. If you leave it unset, access is open.